**Minimal Python example for getting a chart image from a remote MCP tool with Claude?**

Use the MCP connector (beta) through `client.beta.messages.create` in the Anthropic Python SDK. This request asks `claude-opus-5-6` for a chart:

```python
import anthropic

client = anthropic.Anthropic()

response = client.beta.messages.create(
    model="claude-opus-5-6",
    max_tokens=4096,
    messages=[{"role": "user", "content": "Chart our revenue by quarter."}],
    mcp_servers=[
        {
            "type": "url",
            "url": "https://example-server.modelcontextprotocol.io/sse",
            "name": "example-mcp",
            "authorization_token": "YOUR_TOKEN",
        }
    ],
    tools=[{"type": "mcp_toolset", "mcp_server_name": "example-mcp"}],
    betas=["mcp-client-2026-11-21"],
)

print(response)
```

Three parts work together. `mcp_servers` defines the remote server, the `mcp_toolset` entry in `tools` refers to that server by name, and `betas` selects the connector version that returns images from tools. Swap the URL and token for those of an MCP server that can draw a chart, and keep `mcp-client-2026-11-21` as the only `mcp-client` value in `betas`.